The `--target` of a `bun build --compile` build decides which TypeScript Agent SDK platform package your code should import. Each compiled executable embeds the Claude Code binary of a single platform, so the package named in the file-asset import has to match the target. To cross-compile, install the platform package that doesn't match your build machine, as in this example for Linux on x64:

```bash
npm install @anthropic-ai/claude-agent-sdk-linux-x64 --force
```